**I keep my region in the AWS config file and nowhere else. Which Claude Platform on AWS SDKs will actually find it there?**

TypeScript, Rust and, under one condition, Java. The TypeScript and Rust clients check your AWS config file after trying the `AWS_REGION` and `AWS_DEFAULT_REGION` environment variables.

Java works differently. It reads the environment only when you call `AwsBackend.fromEnv()`, and that call uses the default AWS Region provider chain, which also checks the AWS config file and EC2 instance metadata.

For the other SDKs, such as Python or Go, set the region option on the client or export one of the two variables. These clients are in beta and have no default region, so one that needs a region and finds none fails with an error.